Running Claude from an Amazon-Based Backend

Priya maintains the backend for a small logistics company, and nearly everything her team builds runs on Amazon's services. Her manager wants incoming shipping complaints summarized automatically, and Priya has heard good things about Anthropic's Claude models. Her first question is whether she can reach those models through an Amazon service at all.

She can. Claude models can be run through Amazon Bedrock, so Amazon Bedrock is the service for her to look at when she plans the complaint summarizer. The Claude Help Center has an Amazon Bedrock collection of six articles for people in her position. They cover what Amazon Bedrock is, how to get access to Claude there, which AWS Regions offer Claude models, where the documentation is, whom to contact for customer support, and the strategic collaboration between Amazon and Anthropic.